**Who controls whether an artifact goes outside the organization?**

Members of a Claude Team or Enterprise organization don't decide for themselves whether artifacts may be shared with outsiders; that decision belongs to an owner. On a Team plan, a user may find that inviting an outside person by email works from the start, since those invitations are on initially. The separate External sharing setting is off initially, unless the Team came from an in-place upgrade of a Pro, Max or Ultra account.